# Worked Example: Taking a Tool Scope Problem to the MCP Auth IG

Consider a developer who maintains a Model Context Protocol (MCP) server and believes the protocol handles per-tool scopes poorly. She wants the Authorization Interest Group (Auth IG) to consider the problem.

Her first stop is the Discord channel `#auth-wg-tool-scopes`, which once hosted per-tool scope advertisement, step-up authorization and client-side scope accumulation. It was active when the authorization channels were consolidated, but it is now archived and read-only, and the topic continues as a thread in `#auth-ig`. Had her concern been Rich Authorization Requests (RFC 9396), structured denials or remediation hints, she would have used the SEP-2643 / fine-grained authorization thread, which replaced the likewise archived `#auth-wg-fine-grained-authz`.

When a facilitator opens the agenda thread for the next Auth IG Call, she replies:

> Topic: problem pitch on per-tool scope advertisement
> Ask: feedback
> Time needed: 10 minutes

The ask could also have been a decision or awareness. The facilitators agree on the agenda and give out slots before the call begins.

During her slot the two standing questions come up. The first is whether the problem is worth solving, meaning that deployments really need it and that the gap is in the protocol rather than in one product. The second is whether it belongs here: in the core specification, an official ext-auth extension, an unofficial extension, or an upstream standards body.

Suppose both answers are yes. She then drafts a SEP (a proposal under MCP's SEP process) or a pull request to ext-auth, the authorization extensions repository. She secures sponsorship as the SEP guidelines describe and returns to later calls with progress and demos.